An incident runbook for a ski resort's lift-maintenance agent has a step reading "kill the exposed credential, then wait an hour for caches to clear." The developer who inherited it wonders whether the hour is needed and when the resort's own server will notice.

The credential is `ANTHROPIC_ENVIRONMENT_KEY`, the environment service key in self-hosted Claude Managed Agents, a beta feature. The worker, meaning the resort's process that claims work and runs tools, uses the key to poll the work queue and submit results to sessions.

The waiting step can go. Revocation is validated with each request, which means a revoked key fails the very next time the worker calls with it. The corrected runbook says to revoke immediately on suspicion of a leak and to generate a replacement, since the resort's worker needs a new key once the old one stops working.